**Can I split `tool_type` on the underscore, or key rules on `toolset_name`, in Inference hooks?**

Neither is a good idea. Both fields belong to `tool_info`, the object on each `tool_use` block in the tool call frames that Inference hooks (Claude Enterprise only) send to your AI security server.

`tool_type` is the versioned type of a tool defined by Anthropic, for example `web_search_20250305`. All platform tools (those the Claude API runs) have it, as do some client tools. Compare the complete string exactly, without extracting a name or a date from it.

`toolset_name` appears on some tools and names the server or tool group that the tool is part of. It isn't a stable identifier, so it makes a poor key.